**What the mcp-builder example self-check script does**

The example self-check script in the Node/TypeScript SDK v2 guide of Anthropic's mcp-builder skill tests an MCP server with strict `node:assert`. It compares the tool names from `client.listTools()` with an expected list, calls tools with `client.callTool({ name, arguments })`, asserts that `isError` is not set, inspects `structuredContent`, and finishes with `client.close()`.

```typescript
import { strict as assert } from "node:assert";

const { tools } = await client.listTools();
assert.deepEqual(tools.map(tool => tool.name).sort(), ["example_get_user", "example_search_users"]);

const search = await client.callTool({
  name: "example_search_users",
  arguments: { query: "john", limit: 5, response_format: "json" }
});
assert.ok(!search.isError, `search failed: ${JSON.stringify(search.content)}`);
const page = search.structuredContent as { users: { id: string }[]; total: number };

await client.close();
```